The Neon connector for Claude includes troubleshooting and lookup features, according to its listing in the Claude marketplace. For debugging, it can query logs from Serverless Functions and from Object Storage. It can also tune slow queries and search the Neon docs. Each of these is done by giving Claude natural language commands once the connector has been added and authorized.